**New to the Claude Java SDK here. I heard there's an accumulator for streaming, so I was about to write `new MessageAccumulator()`. Is that how you get one, and what do I do with it next?**

Use the static factory instead: `MessageAccumulator.create()`. The class is `com.anthropic.helpers.MessageAccumulator` in the Anthropic Java SDK, and its job is to build the final message out of the streaming events. Create it before opening the stream, so the variable is still in scope when the `try` block ends, and hand each event to its `accumulate` method:

```java
MessageAccumulator accumulator = MessageAccumulator.create();
try (StreamResponse<RawMessageStreamEvent> streamResponse = client.messages().createStreaming(params)) {
    streamResponse.stream().forEach(accumulator::accumulate);
}
Message message = accumulator.message();
```

The last line throws if the stream wasn't read to its end. With `client.beta().messages()`, the matching class is `BetaMessageAccumulator`.